**Compilation rules in the Claude Cookbook moderation compiler**

The compiler prompt in the Claude Cookbook guide "Content policy enforcement with Claude" gives Claude six compilation rules for turning policy prose into JSON rules. They include these:

- Split scope (where a rule applies) from violation (what is wrong).
- Compile one clause that lists several values to a single `in` rule, not to copies.
- Turn several requirements into several rules.
- Prefer operators on existing fields, then derived fields (model-judged values), then `uncompilable`.
- Never invent fields.